A volunteer who runs a community seed swap wants her slides to feel alive and natural instead of corporate and gray. She has heard that Anthropic publishes skills for Claude, which are folders of instructions, scripts and resources that Claude loads dynamically for specialized tasks, and she wonders whether one of them includes a ready-made look with a garden feel.

One does. The theme-factory skill in Anthropic's anthropics/skills GitHub repository includes a theme called Botanical Garden. It is described as "a fresh and organic theme featuring vibrant garden-inspired colors for lively presentations," which matches the mood she is after. To read its definition, she opens this file in the repository:

```
skills/theme-factory/themes/botanical-garden.md
```

That file sets out the theme's color palette, its typography and the kinds of content it suits best.